**What the browser and computer SDK toolsets leave out**

The browser and computer toolsets in the Claude Python and TypeScript SDKs (beta) connect Claude to a browser or desktop and run the checks you configure. They don't ship with a browser, a desktop, a ready-made driver, or a URL policy. The developer provides those. A driver is the code that operates the browser or desktop, and you can start from a provider's driver or write your own with a browser automation library such as Playwright.